**Q: I'm new to enterprise marketing. Why would a campaign take weeks to go live once the brief is written?**

According to Anthropic's case study of Gradial, a platform that executes marketing operations with AI agents, enterprise teams face 20-plus operational steps between a marketing brief and a live campaign. Those steps include brief building, authoring, design, QA, asset tagging, stakeholder approval chains, and coordination across fragmented tools and agencies. The case study describes these workflows as highly bespoke, multiplayer and multidimensional, with fragmented context and many governance requirements. Taken together, the steps can stretch campaign execution timelines to weeks and make the marketer's experience challenging.